**The Download menu in "Deck and facilitator guide"**

The Download menu is part of the "Deck and facilitator guide" lesson in Claude Academy's AI Fluency for pK-12 Train the Trainer course. It saves the deck and the facilitator guide in one of two formats, PDF or HTML. A facilitator can use the saved file to present offline or to print handouts.